For months, Daniel has kept a hand-typed list of tool names and descriptions in his Python reporting app. A teammate runs the server that provides those tools, and whenever she adds one, Daniel's list falls behind until he notices.

The teammate's program is an MCP server, and an MCP client, the component that connects an application to such a server, can request the available tools directly. The Claude Academy course "Claude with Amazon Bedrock" does this in a wrapper class around the MCP Python SDK's client session, which is the actual connection:

```python
async def list_tools(self) -> list[types.Tool]:
    result = await self.session().list_tools()
    return result.tools
```

The method awaits the session's `list_tools()` and returns the result's `tools` attribute rather than the whole result. If Daniel sends these definitions to Claude through Amazon Bedrock, they need converting first, because the MCP tool schema format differs slightly from what Bedrock requires.